Priya maintains an open-source library and wants to watch an agent carry a bug report all the way to a merged pull request before she tries anything on her own project. She needs a practice setting that is complete in itself.

The anthropics/claude-cookbooks repository on GitHub has one at `managed_agents/example_data/orchestrate`. The directory is a self-contained mock of a maintainer workflow for driving an issue to a merged PR. It is used by `CMA_orchestrate_issue_to_pr.py`, a cookbook for Claude Managed Agents, which is Anthropic's hosted runtime for stateful, tool-using agents.

The cookbook zips the directory and hands it to the agent. In that bundle the agent gets a fake of the relevant `gh` subcommands, a bug report, source files with a buggy `slugify()` function, and the failing tests that catch the bug.